When an insurer doubts that coverage applies but has not refused the claim, it can notify the insured of the open question while it keeps investigating and, as appropriate, defending. In the sample claims manual for the fictional Acme Insurance, part of Anthropic's claude-cookbooks repository, that notice names the issue in an `[ISSUE]` placeholder and preserves three options should coverage turn out not to apply: denying coverage, withdrawing from defense, or seeking reimbursement. Sending it does not deny the claim. The manual calls this letter a reservation of rights and labels it Template ROR-01.